**Q: Does a bigger context window change how an unmanaged Claude agent fails, or just when?**

It changes how. The Claude Cookbook's context engineering notebook (March 20, 2026) examined one research agent run, with no context management, under two window sizes.

On a 1M-token window, which Claude Sonnet 4.6 and Claude Opus 4.6 provide, the run completed at 335,279 tokens. The costs were gradual: context rot (weaker recall of buried details as the window fills) and prefill latency that grows with context length.

On a 200K-token window, the cap for earlier models, the trajectory was the same until it crossed 200K, and then it hard-stopped because the API rejects the next request. Context was 168,242 tokens at turn 3 and 332,821 at turn 4. The 200K view was the same trajectory clipped, not a second run.